**The "Automatically import earlier third-party sessions" switch and early-migrated devices**

The **Automatically import earlier third-party sessions** switch in the Enterprise Admin Console controls automatic import, and it also matters for devices that migrated before Claude Desktop 5.11492.0. Those devices can be missing items. An update can bring some of the missing items, the first time the device starts the release that adds them or a later one, but only while this switch is on. Turning it on has a wider effect as well: devices that haven't migrated yet will migrate. The switch is under **Claude.ai data import** at **Organization settings > Desktop 3P > Capabilities**.